Claude Fable 5.1, at its default effort, solved 92.3% of problems on Anthropic's SWE-bench Pro subset at a cost of $1.19 USD per solved task. Anthropic ran it on August 26, 2026, and counted the result over 478 problems, the set also used for Claude Opus 5.5 comparisons. The figure comes from one run and is not an average of several.